Denise runs a small brokerage, and her agents have started asking whether Claude can help with their leads and deals. She wants to know whether anything exists for her line of work, and whether it suits a whole office or only an agent working alone.

The Claude marketplace on claude.com lists a plugin called Zapier for Real Estate, at https://claude.com/marketplace/plugins/zapier-for-real-estate. Its listing names three audiences: agents, teams and brokerages. Denise's office falls under the last of these, and each of her agents falls under the first. The stated purpose of the plugin is to work real estate leads and deals, which is the job her agents asked about. She can send them the marketplace address so that they can read the listing themselves.